**Q: I've covered equities for years and usage statistics don't impress me much. What changed in the actual work at NBIM once it had Claude?**

For analysts, Anthropic's financial services guide to building autonomous AI agents reports three changes at Norwegian Bank Investment Management (NBIM), the manager of Norway's sovereign wealth fund. Transformed workflows let them analyze more companies, increase how often they ran their analysis, and improve its quality. The guide also reports that adoption reached the whole organization, with employees using Claude for everything from complex financial analysis to coding and personal productivity. It lists these among the results that NBIM's AI transformation delivered within its first year.